**How to delete a memory from a Managed Agents memory store (Python)**

Claude Managed Agents memory stores (public beta) hold text files called memories that survive from one session to the next. Your own application code, running host-side rather than inside the agent's container, can remove one of them with the Python SDK. The SDK adds the `agent-memory-2026-07-22` beta header to these calls for you.

**1. Get the memory's ID.** Deletion addresses a memory by its `mem_...` ID, not by its path. The object returned when you create or retrieve a memory exposes it as `mem.id`.

**2. Delete it.** Pass the ID first and the store as a keyword argument:

```python
client.beta.memory_stores.memories.delete(mem.id, memory_store_id=store.id)
```

**3. Make it conditional if the content may have changed.** The call accepts `expected_content_sha256`, which ties the delete to the memory's content hash. Supply the hash from the copy you read:

```python
mem = client.beta.memory_stores.memories.retrieve(memory_id, memory_store_id=store.id)

client.beta.memory_stores.memories.delete(
    mem.id,
    memory_store_id=store.id,
    expected_content_sha256=mem.content_sha256,
)
```

This form suits a review workflow where someone reads a memory, decides it is wrong, and wants to remove exactly the text that was reviewed.

**4. Know what gets recorded.** A delete counts as a mutation, so it produces a memory version, an immutable `memver_...` snapshot. That version's `operation` field is `"deleted"`, in contrast to `"created"` for a `memories.create` at a new path and `"modified"` for a `memories.update` that alters content, path, or both. Like any version, it names the responsible party in `created_by`, an actor object typed `session_actor`, `api_actor` or `user_actor`.